**Our contract bot on Claude Managed Agents has `workflows` enabled, yet it read five contracts one at a time. Is the setting broken?**

Probably not. In Claude Managed Agents (beta), dynamic workflows let the agent write a program that runs many agents in the background, called a workflow run. Enabling them only gives the agent the ability to start such runs, and the agent determines when to start one. You can steer that decision in two places. Put an instruction in the agent's system prompt describing when a run is wanted, or ask for a run in the `user.message` that describes the work. The session is created the same way as for any other agent. Dynamic workflows need the `multiagent_20261001` type, which Amazon Bedrock doesn't offer.